**Claude declined to summarize my conversation. Where can I see why, and what should my app do next?**

A declined on-demand compaction request (Claude API beta `compact-2026-09-04`) comes back as a 200 with empty `content` and `stop_reason` set to `"refusal"`. Look at `stop_details`, which identifies the policy category behind the refusal. Summarization is held to the same safeguards as your other requests.

Your next step is to continue without a summary: keep the history you have and send the next turn as usual.

Handle `"end_turn"` the same way. On a compaction request, that value means the call returned no text, so there is no `compaction` block to swap in. After either result, you can try compacting again later.